**Paid invoices for Claude plans are final**

A paid invoice for a web-purchased Claude Pro, Max, or Ultra plan is finalized, and there is no way to edit the information on it. The limit applies to Anthropic as well as to the subscriber. Anthropic's internal teams cannot reissue a paid invoice, and they cannot modify information on previous invoices.